Masking or excluding sensitive fields in production session replay is something an agent can do itself when it has tools for the purpose. Precision tools of this kind, along with agent-friendly scanning tools for DLP (data loss prevention) delivered over MCP (the Model Context Protocol), form the privacy offering of Subtext, the agent-oriented session replay product in the Claude marketplace.